On his first day with an inherited Python project, Daniel opens `mcp_client.py` and finds two things that both seem to handle the connection to a tool process. One is a class defined in the file, and the other comes from a library. He is tempted to delete one as a duplicate.

Both belong there. A Python client for the Model Context Protocol (MCP), built the way the Claude Academy course "Building with the Claude API" builds it, has two main components. The Client Session is the actual connection to the MCP server and is part of the MCP Python SDK. The MCP Client is a custom class that the developer writes to make the session easier to use. They form a chain: the MCP Client connects to the Client Session, which connects to the separate MCP server. Daniel's application code calls the custom class, and that class uses the session.